`claude mcp login` is the Claude Code shell command that gets an authorization link for a claude.ai connector. When you drive a session over Remote Control from a phone or browser, run it in a terminal on the machine where the session runs, such as over SSH, and put the connector's name in quotes:

```bash
claude mcp login "claude.ai Slack" --no-browser
```

The command prints a claude.ai link and then exits. Open that link in your browser and complete the authorization on claude.ai. The mobile app and the web can't run this command.